**`tool_addition` without the inline beta cannot redefine a tool**

`tool_addition` is the content block that adds a tool to a Claude conversation between turns. It can replace an existing definition only when the request carries the beta header `inline-tools-2026-09-15`. Under `mid-conversation-tool-changes-2026-07-01`, which works by reference and is the only such header on Bedrock Mantle and Vertex, no block changes a tool under the same name. In that case, freeze each tool's text for the life of the conversation and introduce revised text when a new conversation starts.